The Files View panel in Skyline, the MacCoss Lab's protein analysis software, is an interface showing all document-related files, with file system monitoring and drag-and-drop organization. It was a year-long project that sat unfinished after the developer who owned it left. Brendan MacLean picked it up with Claude Code and completed it in two weeks, with all final commits co-authored by Claude. "Prior efforts left in that shape have typically ended up being discarded," he says.